Counsel who have never written down their litigation risk framework can finish litigation-legal setup with a standalone memo covering their risk calibration and authority ladder, because Claude is told to offer one when no memo was uploaded. The material comes from six sets of questions asked when no document is shared, starting with risk appetite and severity × likelihood, moving through materiality thresholds, settlement authority and plain-English escalation, and ending with the insurance profile. Together these form Pillar 1 (Risk calibration) of the in-house path in the `/cold-start-interview` skill of anthropics/claude-for-legal.